Phase 1 of Skill 8 (Integration and Synthesis), in the Bio-Research plugin's scientific-problem-selection skill, is titled "Gather Your Skill Outputs." Its checklist names one completed document per earlier skill: the Problem Ideation Document (Skill 1), Risk Assessment Matrix (Skill 2), Impact Assessment Document (Skill 3), Parameter Strategy Document (Skill 4), Decision Tree Map (Skill 5), Adversity Playbook (Skill 6) and Problem Inversion Analysis (Skill 7). The last item is collected only if applicable.